# Two requests, two standards: how a Linked billing refresh is judged

A refresh in Linked billing (Claude Platform OAuth, beta) trades a customer's refresh token for a new pair of OAuth tokens and replaces the token that was sent. Anthropic's Python sample, `refresh_connection()`, marks the stored record `on_hold` before sending, and sends the token no more than twice per call. The two sends are read by different rules.

The first response is sorted with some care. A failure to connect, or a refusal such as a `429`, leaves the refresh token usable, so the hold comes off. A refresh counts as lost when the client raises an `httpx2.TransportError` other than a connect error or connect timeout, or when the status is 500 or higher. One `5xx` is exempt: a `503` whose body has `"type": "error"` at the top level and whose headers include `retry-after`. A `503` missing either mark is lost.

After a loss, the identical request goes out again only if no more than 4 seconds have elapsed. A read timeout takes 10 seconds, so it never earns a second send and raises `RefreshOnHoldError` directly.

The second response gets no sorting, because the first request may already have replaced the token:

| Outcome | As first request | As second request |
| --- | --- | --- |
| Connect failure | Hold lifted | `RefreshOnHoldError` |
| `429` or `503` refusal | Hold lifted | `RefreshOnHoldError` |
| `invalid_grant` | Held, reason `"invalid_grant"` | Held, reason `"lost"` |
| `200` | New tokens saved | New tokens saved |

That gives three ways out of a hold: a first request that never connected, a first request refused with the token intact, and a successful refresh whose new tokens were written. A failed write keeps the hold. Extra retries around the call are unsafe, since a late retry ends the customer's link.